**Ramp's Path with Claude Code, from Evaluation to Long-Term Plans**

Anthropic's customer story on the financial operations platform Ramp traces how the company's use of Claude Code developed. The stages carry no dates, and the middle ones may overlap.

**Evaluation.** Ramp's engineering team compared multiple AI coding assistants and settled on Claude Code. The team particularly valued its code suggestions, which it found strong, and its effective integration with tools. In the team's view, these distinguished it from other AI models.

**Grassroots spread.** Individual experimentation turned quickly into a movement. According to Austin Ray, Senior Software Engineer at Ramp, engineers who tried the tool on their own found the experience so transformative that they felt compelled to tell colleagues.

**Custom extensions.** Ramp developed extensions that link Claude Code to its testing frameworks through the command-line interface. Claude Code runs from the terminal and handles standard input/output streams like traditional developer tools, so engineers pipe data between it and the frameworks to automate the loop of writing code, creating tests and fixing errors.

**Use across teams.** Zack Field, Engineer at Ramp, reported usage in product, design, data and engineering teams. He singled out colleagues who worked with Ramp's Snowflake data warehouse in natural language where complex queries would otherwise be needed.

**Long-term view.** Ramp focused on making its AI tools more effective through organization-wide process changes, so that engineers and AI systems would improve together. The company foresaw AI handling more implementation details while engineers concentrated increasingly on high-level architecture, innovation and customer-centric problem solving.